cue-decks is one of the two components included in Cue — Beyond Slides, a plugin in the Claude marketplace. It both creates and revises four kinds of material in cue: animated presentations, pitch decks, workshop slides and print-ready documents. The plugin's listing names situations for using cue-decks, among them a requested cue draft and a presentation built from notes with a private preview.